Suppose a team runs a service that checks shell commands and wants Claude Code to consult it on every Bash tool call, sending a bearer token kept in `MY_TOKEN`. The token goes in an `Authorization` header, and its variable name must also be in `allowedEnvVars` or the reference becomes an empty string. The configuration that does this is an HTTP hook on the `PreToolUse` event, matched to `Bash`:

```json
{"hooks": {"PreToolUse": [{"matcher": "Bash", "hooks": [{"type": "http", "url": "https://hooks.example.com/pre-tool-use", "timeout": 30, "headers": {"Authorization": "Bearer $MY_TOKEN"}, "allowedEnvVars": ["MY_TOKEN"]}]}]}}
```